Getting a meeting's topic when it starts, its UUID when it ends, or a finished recording's details all starts with unpacking the Zoom webhook body:

```javascript
const { event, payload } = req.body;
```

After that, `meeting.started` is handled by logging `payload.object.topic`, `meeting.ended` by logging `payload.object.uuid`, and `recording.completed` by calling `processRecording(payload.object)`. In each case the details come from `payload.object`, as shown in the Express handler example of the partner-built Zoom plugin in Anthropic's knowledge-work-plugins repository.